The `content` array on a `web_search_tool_result` block's `content_block_start` event is where web search results were found in Anthropic's example Claude Messages API stream with Claude Opus 5.6. The block sat at index 2, and it produced no `content_block_delta` events. The very next event closed it:

```sse
event: content_block_stop
data: {"type":"content_block_stop","index":2}
```

Text blocks and the search call in that same stream behaved differently, starting empty and filling in through deltas.